**Getting a prompt fix into production with Managed Agents**

A repaired prompt should go through the same evaluation and promotion process as the change that caused the regression. After a rollback, production callers of a Managed Agents agent remain pinned to the working version while the fix is prepared. Once it is ready, it is scored, compared with the pinned version, and promoted through the normal review of the production pin. Versions are immutable, which is why the fix arrives as a new version such as v3, created with `agents.update`.